An IT administrator at a mid-sized publishing house gets a request from two teams at once. Editors want Claude in their documents, and the publicity staff want it in their email. He needs to know where to install it and whether one install covers both.

According to Anthropic's December 16, 2026 post "Advancing Claude for Microsoft 365," admins can install the Claude add-ins from the Microsoft 365 admin center. The add-ins come in two listings. One listing covers Excel, PowerPoint and Word together, and a separate listing covers Outlook. To serve both teams, the administrator needs both: the shared listing gives the editors Claude for Word, and the Outlook listing gives the publicity staff Claude for Outlook. For help planning a rollout, Anthropic directs customers to talk to its sales team.